A chat interface can show Claude's answer while it is still arriving if the Claude Messages API sends the response incrementally. The API does this over server-sent events, abbreviated SSE, and the increments, called deltas, cover text, tool use, and thinking. To turn the behavior on, include one field when creating the Message: set `"stream": true` in the request.